# Code review: moving a connector's sign-in check out of the tool handler

**Context.** The pull request adds lazy authentication (sign-in deferred until a protected tool is called) to a TypeScript Express MCP server for a Claude connector, built on `@modelcontextprotocol/sdk` over Streamable HTTP. The draft checked the token inside the `get_my_orders` tool handler.

**Comment 1: the check is in the wrong layer.** Claude begins sign-in only when the HTTP request fails with `401 Unauthorized` and a `WWW-Authenticate` header. Once the MCP SDK is running a tool, anything the handler returns is wrapped in a `200`, so a tool handler can never send that response. Move the check into the `POST /mcp` handler and run it on the parsed JSON-RPC body:

```ts
if (req.body === undefined) {
  res.sendStatus(415);
  return;
}
const token = extractBearer(req);
const authed = await isTokenValid(token);

if (!authed && callsProtectedTool(req.body)) {
  res
    .status(401)
    .set("WWW-Authenticate", WWW_AUTHENTICATE)
    .json({
      error: "invalid_token",
      error_description: "Authentication required for this tool",
    });
  return;
}
```

Here `callsProtectedTool` reports whether the body calls a protected tool, and `WWW_AUTHENTICATE` holds the challenge header value. Create the `StreamableHTTPServerTransport` and call `transport.handleRequest(req, res, req.body)` only after this block. Without the early `return`, the refusal becomes a `200` tool result.

**Comment 2: body parsing.** The gate depends on `req.body`, so `express.json()` has to be mounted on `/mcp` ahead of the handler. The `415` branch refuses any request it didn't parse.

**Comment 3: blocking.** `isTokenValid()` was copied from Anthropic's example server, where it is a stub. Replace it with real verification in one of two ways: check the JWT signature, `exp`, that `iss` matches our authorization server, and that `aud` equals the `resource` value in our protected resource metadata; or use RFC 7662 token introspection against the identity provider.